**400 when archiving a dream**

*`POST /v1/dreams/{dream_id}/archive` gives me a 400. The dream is still running. Why?*

The dream's status explains it. The Claude API's Archive a Dream endpoint rejects any dream that is `pending` or `running` with a 400 error. Only dreams in a `completed`, `failed`, or `canceled` state can be archived.

If you want to get rid of a dream (the asynchronous memory-store reorganization job) that hasn't finished, cancel it first. Once its status is `canceled`, send the archive request again. Bear in mind that archiving can't be undone, and that the Dreams API is in research preview, so its request and response shapes may change.